**Getting a new token right away after a refused grant**

Starting a fresh session doesn't avoid the wait that follows a refusal. Once an MCP server's authorization server has refused the grant for an agent in Claude Managed Agents, Anthropic holds off before sending the next one. An ordinary retry is another message to the session. For an immediate token request, record the credential's current values, archive or delete it, and create a new one. This replacement applies to the `wag` credential used by workload authorization grants, which are in beta.